**Q: Two calls pending confirmation in a Managed Agents async tools session. I allow the second. Does it queue behind the first?**

Don't count on a queue. With async tools in Claude Managed Agents (beta, header `managed-agents-2026-04-01`), where the agent makes tool calls from scripts, you should expect any order. A call that you allow can start while an earlier call still waits for your confirmation. Leaving the first call unanswered therefore doesn't act as a gate on the second. If the second step is only safe once the first has finished, withhold your confirmation of the second call until then.